An office copilot has prompt caching in place on the Claude API, but cache hits are erratic. The code attaches only Excel support for some messages and adds PowerPoint support when a user mentions slides.

Those capabilities are Agent Skills, folders of instructions, scripts and resources listed in the `container` parameter of a Messages request. Skills are rendered into the system prompt in a fixed order, which makes the list part of the prefix that prompt caching reuses. Sending the same list gives the same prefix and a cache hit. Going from `[xlsx]` to `[xlsx, pptx]` changes the prefix and causes a miss.

For the best caching results, the copilot should keep its list, order included, the same across requests. In Python, a workflow that needs both can reuse one value:

```python
container = {
    "skills": [
        {"type": "anthropic", "skill_id": "xlsx", "version": "latest"},
        {"type": "anthropic", "skill_id": "pptx", "version": "latest"},
    ]
}
```